# Takedown Notice and Counter-Notice Compared in `/ip-legal:takedown`

Two modes of the `/ip-legal:takedown` skill, part of the ip-legal plugin in Anthropic's anthropics/claude-for-legal repository, produce outgoing documents under DMCA §512. Each ends with a "loud gate," the skill's name for the checkpoint that precedes written output.

| | `--send` | `--counter` |
|---|---|---|
| Document drafted | §512(c)(3) takedown notice | §512(g)(3) counter-notice |
| Effect, as the skill describes it | Content is pulled with no judicial review | Content is put back |
| Work before drafting | Identify the work and the infringing material, pass the fair-use gate (*Lenz*), cover good-faith belief and accuracy/authority | Confirm the four-part predicate |
| Subject of the loud gate | Perjury / §512(f) | The federal-jurisdiction admission and the perjury statement |

The predicate for `--counter` consists of a removal made in response to a §512 notice, a good-faith belief of mistake or misidentification, readiness for the federal-jurisdiction admission, and an attorney in the loop.

The two documents have much in common by the skill's account. Both are sworn statements inside a system that it calls fast, cheap and consequential, and it says outright that a takedown is made under penalty of perjury. Both decisions can become litigation. Both provisions also work element by element, so every required element of §512(c)(3) or §512(g)(3) must be present or the notice is defective.

Jurisdiction is where the counter-notice adds a commitment of its own. According to the skill, a counter-notice consents to federal court jurisdiction in the claimant's district, or in a designated district when the subscriber is outside the US. Its warning on the point reads: "This is not a formality."